Gustavo runs a bakery and is building its ordering site with Claude Code. He asks for a checkout page, and before writing code Claude shows him a short list of choices about how customers should receive orders: pickup or delivery. His real answer, pickup on weekdays and delivery on Saturdays, isn't on the list.

The list comes from `AskUserQuestion`, the built-in Claude Code tool that Claude uses to ask multiple-choice questions when it needs a decision or a clarification. There are two ways to respond. Gustavo can pick one of the offered options, or he can type his own text through the `Other` row. Since neither option matches his schedule, he selects `Other` and describes it in his own words.

By default a question stays open until he answers it, so he can check the shop's calendar first.